**`/v1/tunnels` and its data handling status**

`/v1/tunnels` is the Claude API endpoint to which the data handling status of MCP tunnels applies. MCP tunnels are the research preview feature on Claude Platform that connects a workspace to private Model Context Protocol (MCP) servers. Two values make up the status for this endpoint: it is not eligible for zero data retention (ZDR), and it is not eligible for HIPAA.